**Setting up group configurations without affecting members**

Adding, ranking and checking Claude Code group configurations changes nothing for members at first: the organization-wide server-managed settings stay in force through all of that preparation. Delivery changes only at the final step, and then takes up to about an hour, with keys that apply only at the next launch waiting for that launch. On an Enterprise plan without HIPAA enabled, that final step is confirming **Switch to group-based configurations** in the top banner of the Managed settings page.